**Q: How do I deploy the `docket-watcher` managed agent, and what should the environment variables point to?**

For the `docket-watcher` template in Anthropic's anthropics/claude-for-legal repository, export four variables and run the deploy script:

```bash
export ANTHROPIC_API_KEY=sk-ant-...
export TRELLIS_MCP_URL=...
export COURTLISTENER_MCP_URL=...
export GDRIVE_MCP_URL=...
../../scripts/deploy-managed-agent.sh docket-watcher
```

`TRELLIS_MCP_URL` and `COURTLISTENER_MCP_URL` must point at your own deployment's endpoints, with whatever authentication your platform requires. Trellis covers state trial courts, and CourtListener / PACER covers federal courts. `GDRIVE_MCP_URL`, or a substitute for it, points at wherever your jurisdiction-rule tables live. Setting these URLs is only one of the adaptation steps that the README requires before the template will work in production.